**Q: Am I right that a vendor review done without reading the linked DPA can't fully cover data protection?**

Yes, and the `vendor-agreement-review` skill in Anthropic's commercial-legal plugin says so in the note it has Claude add to the memo. According to the skill, the DPA (data processing agreement) carries the contract's real data terms. It names five of them: subprocessor rights, breach-notification timing, data-return mechanics, standard contractual clauses and audit rights. When an agreement incorporates the DPA by URL and nobody has read it, the note states: "Without reading it, the data-protection analysis below is partial."